Business-pulse, a skill in Anthropic's small-business plugin, is meant to trigger when an owner asks how the business is doing or requests a snapshot, a daily brief, or a Friday recap. Phrases such as "what am I missing" and "catch me up on the business" also call it up. A start-of-week briefing is handled differently: that request routes to /monday-brief, which runs business-pulse as the first link in its chain.